A bookkeeper, Priyanka, relies on an old invoicing program that exists only as software installed on her office PC. There is no online edition and no web login. She would also like Claude to work with what she has just copied and with files on the drive.

Each of these needs points to a desktop extension rather than a remote connector. Claude's remote connectors reach tools through the web and suit cloud services. A desktop extension runs locally, and it is the choice when a tool needs OS-level access, such as the filesystem, the clipboard or local processes. It is also the choice when no cloud version exists to connect to.

Priyanka installs extensions in Claude Desktop under Settings → Desktop app → "Manage" next to Extensions. They work in Claude Desktop and Claude Code only, not on web or mobile.